To preserve context, a documentary editor's tool reuses the same agent session from Monday's rough cut onward. On Friday the agent sends a long color-correction job to an MCP server, and the result never reaches it.

The session's age is the likely cause. The tool runs on first-party Claude Managed Agents (beta, header `managed-agents-2026-04-01`), and the job is an MCP Task, a call that an MCP server runs as a long job in a session with async tools. On the first-party service, a session can require reauthentication once it is several days old. If that happens before the task ends, the session goes idle with an error and the script that made the call doesn't get the result.

The developer should start long MCP Tasks in a new session rather than in the week-old one.